"Directional" is the label attached to the final result of an eval hill-climbing run on a Claude-powered app when the run used no train/test split. With no separate test set to score, the reported number is the whole-set delta: the difference between the baseline's score and the winning version's score over all of the eval's cases. That delta takes the place of the usual test-score headline and must carry the label.